Hana is building a desktop AI application for architects that needs data from three outside programs: a drawing archive, a materials database and an issue tracker. Her first sketch shows a single connection object that juggles all three.

The Model Context Protocol (MCP) arranges this differently. It follows a client-server architecture in which the AI application, called the MCP host, connects to one or more MCP servers, the programs that provide context. The host does so by creating one MCP client per server, and every client keeps a dedicated connection to its own server. Hana's application is the host, so it should create three clients: one for the archive server, one for the database server and one for the tracker server. Adding a fourth server later means creating a fourth client.